Two coworkers at a logistics company sit side by side making keys for the Anthropic API. Rafael's form has four fields, while Ines's has fewer, and she wonders whether her screen failed to load.

Her screen may be working correctly. The Create key dialog on the API keys page of the Claude Console can contain Name, Expires, Linked account, and Scope, but not every user sees all four. Which fields appear depends on the user's organization and role. Ines simply completes the ones she has. Both of them then copy their keys right away, since the Console displays the full key a single time and a lost key must be replaced with a new one.